A pull request, or a branch with an early version of the API, should not fail because the API changed. To prevent that, the Anthropic Rust SDK puts `#[ignore]` on every tripwire (a test that fails rather than a library build) that an API change can trigger, and includes `tripwire` in the test's name or module. Only `synced/published` has these tests run by CI. A contributor to anthropics/anthropic-sdk-rust who edits one of the checked lists therefore runs them by hand with `./scripts/tripwires`.